# The Agent SDK and LLM gateways

Organizations sometimes place an LLM gateway, a proxy of their own, between Claude Code and the model provider. A developer looking through the Agent SDK for a gateway setting won't find one, because the SDK offers no options specific to gateways. It spawns a Claude Code process and hands that process environment variables. Routing through a gateway therefore means getting variables such as `ANTHROPIC_BASE_URL` (the gateway's address) and `ANTHROPIC_AUTH_TOKEN` (a bearer credential) into the spawned process. They can arrive by inheritance from the parent process or through the SDK's `env` option.

Both the TypeScript and Python SDKs accept `env`, but they give it different meanings.

**TypeScript replaces.** With no `options.env`, the child process inherits the parent's environment. Supplying `options.env` substitutes that object for the whole environment. Spreading `process.env` into it preserves the inherited values, including any gateway variables:

```ts
const result = query({
  prompt: "...",
  options: {
    env: {
      ...process.env,
      ANTHROPIC_BASE_URL: "https://llm-gateway.example.com",
      ANTHROPIC_AUTH_TOKEN: process.env.GATEWAY_KEY,
    },
  },
})
```

**Python merges.** Whatever is passed to `ClaudeAgentOptions(env=...)` is layered over the inherited environment. Gateway variables that the parent process already has reach Claude Code with no spreading step:

```python
options = ClaudeAgentOptions(
    env={
        "ANTHROPIC_BASE_URL": "https://llm-gateway.example.com",
        "ANTHROPIC_AUTH_TOKEN": os.environ["GATEWAY_KEY"],
    }
)
```

The difference matters most when an agent is ported between languages. A Python program that sets one unrelated variable in `env` keeps its inherited gateway routing. A line-for-line TypeScript translation without `...process.env` drops the inherited gateway variables.